Late in a long migration job, Aisha's workflow in the Claude Code terminal hit a usage limit and paused. She logged in with a different account and waited for the work to continue, but nothing moved. She suspects a hang.

The pause is intended. Claude Code 2.1.327 changed a workflow that is paused at a usage limit in the terminal to stay paused after a login. The login alone does not set it going again.

Two things end the pause. One is the return of the earlier login, the one in use before she switched. The other is typing a prompt. Aisha can therefore either go back to her original login or enter a prompt in the terminal session.